After a release, Omar's Model Context Protocol (MCP) client crashes for one customer right after login. The code reads a refresh token from the token response without checking for it, because the client lists `refresh_token` in its `grant_types` metadata and also requests the `offline_access` scope.

That assumption is the bug. Under SEP-2207, an MCP proposal created on 2026-02-04, clients MUST NOT assume that advertising support or requesting `offline_access` guarantees they will receive a refresh token. The Authorization Server retains discretion based on its policies, so this customer's server is allowed to decline. Omar needs a code path that works when no refresh token arrives, while keeping both signals in place for servers that do issue one. SEP-2207 is a Final historical record, and the current MCP specification carries the authoritative requirements.